How work connects to business outcomes, along with members and teams, is data that Claude can read from Find Your Great when the user grants the scope (a category of data) called Team. Stakeholder updates about the user's work, and their status, sit in a different scope of the Find Your Great connector, the one named Impact Updates.